"Try their idea first" is the approach in Claude API latency optimization when a developer arrives with a single change in mind. The idea gets tested without a complete optimization procedure around it, and the developer isn't steered toward something else. A test times the current setup beside the changed one in the same run, on the same tasks, from the same client. The idea may turn out to miss the place where the wait actually accumulates. In that case a measured number shows where the time goes.